The Claude Java SDK can derive the JSON schema for structured outputs (responses from Claude that follow a schema) directly from a Java class. Member visibility decides the default contents of that schema. Every property represented by a `public` field or a `public` getter method is included, while non-`public` fields and getter methods are excluded. Jackson annotations override this default selection.

```java
static class Book {
    public String title;   // included in the schema
    private String notes;  // excluded: not public and has no public getter
}
```